# How to Implement and Test the Core Methods of a Python MCP Client

An application that uses Claude with a Model Context Protocol (MCP) server needs its MCP client for two jobs. It must fetch the list of available tools so that they can be sent to Claude, which corresponds to a ListToolsRequest. It must also run a tool whenever Claude asks for one, which corresponds to a CallToolRequest. The steps below add both abilities to a custom `MCPClient` class built on the MCP Python SDK, in which `self.session()` gives access to the Client Session, the connection to the server.

**Step 1: add `list_tools()`.** The session has a built-in function of the same name. Await it, then hand back the `tools` attribute of what it returns.

```python
async def list_tools(self) -> list[types.Tool]:
    result = await self.session().list_tools()
    return result.tools
```

**Step 2: add `call_tool()`.** This method takes the name of a tool and a dictionary of input parameters, which Claude provides. It forwards both to the MCP server and returns the server's result.

```python
async def call_tool(
    self, tool_name: str, tool_input: dict
) -> types.CallToolResult | None:
    return await self.session().call_tool(tool_name, tool_input)
```

**Step 3: run the client directly.** A small test harness at the bottom of the client file opens the class with `async with`, calls one of the new methods and prints the outcome.

```python
async with MCPClient(
    command="uv", args=["run", "mcp_server.py"]
) as client:
    result = await client.list_tools()
    print(result)
```

A working implementation prints the definitions of the tools that the server in `mcp_server.py` offers. At that point the application code can list tools and execute them through two simple method calls.